Before paying for Claude API credits, it is worth checking which Claude subscription is already in place. Three plans come with API credits every month, and the subscriber can claim them to get started with the API. Those plans are Claude Max, Claude Ultra, and Claude Team. Because the API lacks a free tier and a self-serve trial, a developer on none of the three would typically buy credits on the Claude Console's Billing page.